`system.message` may be placed in the `initial_events` of a Claude Managed Agents (beta) deployment, the list of events that kick off each cron-scheduled run. A session's own `initial_events` do not accept this type. It also does not count as the deployment's required starting event, so a list made up only of `system.message` entries is incomplete. At least one `user.message` or `user.define_outcome` has to be in the list alongside it.